**Quick check on the Anthropic Terraform provider: under `sources.reply_mode`, the channel and parent channel blocks use the same field name, correct?**

Correct. In the `anthropic_beta_claude_tag_slack_channel` resource, which describes a Slack channel set up for Claude Tag, both `sources.reply_mode.slack_channel` and `sources.reply_mode.slack_parent_channel` expose a field called `slack_channel_id`. In each block it is a read-only string that starts with `slch_`.

What differs is the channel that the value identifies. Under `slack_channel`, `slack_channel_id` is the channel's identifier. Under `slack_parent_channel`, the same field name holds the parent channel's identifier, so the block you read it from tells you which of the two you have.